**Q: I maintain validators in terraform-provider-anthropic. Which validation or plan-time rule changes slip past tfcompat?**

Several do. `tfcompat` compares a provider built from checkout OLD with one built from NEW, and it cannot detect:

- a value rule whose limit OLD never states in an error, namely regular expressions, silent custom checks, and semantic equality;
- a length limit added to an attribute whose description lists its values;
- a rule between two fields that OLD never allows together;
- a plan-time rule that depends on a value other than the first two tried, on two fields being present together, or on one field changing alone.

Create is narrower still: there, only the first value is planned.